The iOS Video SDK skill in the Zoom plugin, a partner-built Claude plugin, gives a firm rule about credentials among its important notes: "Keep SDK key/secret on backend only." The Zoom Video SDK key and secret therefore stay off the iOS app. What the app uses instead is a short-lived Video SDK token, generated by the backend, which it presents together with a user identity when joining a session.